Environment variables could override a Go program's chosen Claude API credential under SDK v1. With `ANTHROPIC_API_KEY` or `ANTHROPIC_AUTH_TOKEN` set, the variable took priority over `option.WithConfig`, `option.WithProfile` or `option.WithFederationTokenProvider`. Go SDK v2, on API version `2026-10-21`, removes that override. The environment and on-disk profiles are not searched for a credential once exactly one credential option has been given to `anthropic.NewClient`.